**Dynamic workflows in Claude Managed Agents**

Dynamic workflows are a feature of Claude Managed Agents, which is in beta. The term means many agents working through the pieces of a job in phases. They suit two situations: a design that calls for a team of agents, and work that fans out. A Managed Agents build does not always use them; they come into play when the job has one of those two shapes.